**Resources, Prompts, Tools, Subscriptions, Skills, and Tasks tabs**

Six tabs of the MCP Inspector TUI, the Inspector's terminal interface, work with a server's features. Resources browses and reads resources. Prompts lists prompts and renders them with arguments. Tools views tools and executes them through form-like inputs. Subscriptions subscribes to and unsubscribes from resources. Skills lists skills and verifies their digests and frontmatter. Tasks lists tasks, fetches results, cancels tasks, and clears finished ones. The last three tabs appear only once a connected server supports them.